**Q: First time running Anthropic's Long-Horizon Coding Agent Demo. It's been fifteen minutes and there's not a single commit. Should I be worried?**

Not yet. The onboarding guide for the archived riv2025-long-horizon-coding-agent-demo repository says the agent takes 20-30 minutes before its first commit, and its advice is "Don't panic." The agent, whose model the guide lists as `us.anthropic.claude-opus-4-6-v1` via Amazon Bedrock, builds up a large batch of files before committing anything. Once commits exist, a post-commit hook and a background push loop handle pushing them. The point at which to investigate comes later: if you see no commits after 30+ minutes, the guide says to check the CloudWatch logs for errors.